**`mcp_resource_to_content` in a summarization request (Python)**

`mcp_resource_to_content` turns a Model Context Protocol (MCP) resource into a Claude API content block. It is part of `anthropic.lib.tools.mcp` in the Anthropic Python SDK. For a summary, the block goes into the user message's `content` list next to a text block with the instruction. Here `mcp_client` is an initialized MCP session and `client` is an `AsyncAnthropic()` instance.

```python
from anthropic.lib.tools.mcp import mcp_resource_to_content

resource = await mcp_client.read_resource(uri="file:///path/to/doc.txt")
response = await client.beta.messages.create(
    model="claude-opus-5-6",
    max_tokens=1024,
    messages=[
        {
            "role": "user",
            "content": [
                mcp_resource_to_content(resource),
                {"type": "text", "text": "Summarize this document"},
            ],
        }
    ],
)
print(response)
```